Three kinds of documents are named when Loopio describes faster responses in Claude: RFPs (requests for proposal), security questionnaires and DDQs (due diligence questionnaires). The claim is that a user can answer a whole document of this kind using approved content, follow progress, review the results, and see which content sources each answer came from. This is what Loopio's Claude Marketplace listing says the Loopio plugin offers, and an active Loopio subscription is needed to use it.